A design patent covers less ground when many earlier designs crowd its field. The reason lies in how infringement is judged: the accused design is compared with the patented one through the eyes of an observer who already knows the prior art. This is the ordinary-observer test. Because the prior-art landscape shapes the patent's scope, the infringement-triage skill of the ip-legal plugin, published in Anthropic's claude-for-legal repository, has Claude note both the prior art already identified and the gaps where prior art is still missing.